Two siblings run a bakery and want an ordering site. He does most of his computer work in Claude Code, while she uses Claude and sometimes Cowork. Before settling on an app-building plugin, they want to know whether it is available in the places each of them already works, or only in one.

The Floot plugin covers all three. Floot, listed in the Claude marketplace for building and hosting websites and mobile apps with the user's own Claude subscription, carries this line in its listing: "Works in Claude, Claude Code and Cowork." The brother can describe an app from Claude Code, and the sister can use the plugin from Claude or from Cowork. According to Floot, the user describes what they want and Claude writes the code in a Floot project.